A federation rule in the Claude API's workload identity federation references a federation issuer, which is a registered external OIDC identity provider, and a rule's issuer cannot be changed. This shapes how an administrator uses the beta Archive Federation Issuer endpoint, `POST /v1/organizations/federation_issuers/{federation_issuer_id}/archive`. Before calling it, the administrator archives the live rules that reference the issuer, or recreates those rules against another issuer. The endpoint answers 400 while a live rule still references the issuer.